`server-side-fallback-2026-07-01` is the beta name for server-side refusal fallbacks on the Claude API. In the Rust SDK (crate `anthropic`, beta), pass it to `add_beta()`, set `fallbacks` to `BetaFallbacksParam::Default`, and send the request through `client.beta().messages()`. The params must be the `MessageCreateParams` from `anthropic::types::beta::messages`, built with `BetaMessageParam` messages.

```rust
use anthropic::types::beta::messages::{BetaFallbacksParam, BetaMessageParam, MessageCreateParams};

let params = MessageCreateParams::new("claude-opus-5-6", [BetaMessageParam::user("Hello")], 16000)
    .add_beta("server-side-fallback-2026-07-01")
    .fallbacks(BetaFallbacksParam::Default);
let message = client.beta().messages().create(params).await?;
```